**Q: What do I actually get at the end when I use the risk-assessment skill from Anthropic's Operations plugin? I don't want a giant dump of every imaginable problem.**

The skill tells Claude to deliver a risk register, meaning a list of risks documented with fields such as likelihood, impact, mitigation and owner. Its output instruction reads: "Produce a prioritized risk register with specific, actionable mitigations. Focus on risks that are controllable and material." The instruction sets three requirements. The register is to be prioritized, the mitigations are to be specific and actionable, and attention goes to risks that are both controllable and material. The skill is defined in `operations/skills/risk-assessment/SKILL.md` in the anthropics/knowledge-work-plugins repository.